The `org:admin` scope is what an access token carries when it sends sensitive actions to the Admin API in a Claude Console organization. Sensitive actions are the requests able to change who has access, weaken the organization's protections, or move its data. By default, no type of API key can perform them. The access token is preferred because it is short-lived, so a leaked one does limited harm. One request takes a different scope: the user profile `data_controls` request needs `user:developer` or `workspace:developer`.